**Zoom Rivet as an orchestration layer**

Zoom Rivet acts as an orchestration layer, in the description given by the Rivet SDK skill of the partner-built Zoom plugin for Claude. The skill names three things that the layer supplies: typed endpoint wrappers for API operations, webhook consumer methods for events, and OAuth helper behavior embedded in the client lifecycle. It lists this architecture as a pattern confirmed by validating Zoom's Rivet repositories.